`^[a-z0-9-]+$` is the pattern that names of Workload Identity Federation (WIF) resources on Claude Platform must match. It applies to service accounts, federation issuers and federation rules alike, so `inference-worker`, `github-actions` and `gha-deploy` all qualify. A name must also be between 1 and 255 characters long. Uniqueness is enforced within an organization separately for each resource type, so two rules in one organization cannot share a name.